**YAML quoting in plugin settings values**

YAML treats `value`, `"value"` and `'value'` as equivalent strings. A bash parser for the frontmatter of a `.claude/plugin-name.local.md` file should therefore strip both kinds of surrounding quotes. The plugin-settings parsing guide in the plugin-dev toolkit for Claude Code adds two `sed` stages after extracting a field from `$FRONTMATTER`, the YAML block between the `---` markers: one stage for double quotes and one for single quotes.

```bash
VALUE=$(echo "$FRONTMATTER" | grep '^field:' | sed 's/field: *//' | sed 's/^"\(.*\)"$/\1/' | sed "s/^'\\(.*\\)'$/\\1/")
```